**Q: My Claude Code plugin bundles an `.mcpb` MCP server. Don't I have to open `/plugin` → Configure after installing before that server will start?**

That visit is avoidable as of Claude Code 2.1.285 (September 29, 2026). The release added a `<server>.<key>=<value>` form to the `--config` option of `claude plugin install`. With it, you set the bundled `.mcpb` MCP server's own settings at install time, and the server starts without a trip to `/plugin` → Configure.

```
claude plugin install <plugin> --config <server>.<key>=<value>
```

Here `<server>` names the bundled MCP server, `<key>` is one of that server's settings, and `<value>` is what you want it set to. The dot between the server name and the key is part of the form.